# Incident review: a Foundry key that never reached the server

This example follows a team running self-hosted Claude Managed Agents on Docker Compose as it moved from the Claude API to Microsoft Foundry.

**What the team did.** An operator put the Foundry `inference:` block in the settings file, added `ANTHROPIC_FOUNDRY_API_KEY` to the Compose stack by editing `.env` and `docker-compose.yml`, and restarted the servers.

**What went wrong.** A Docker Compose restart doesn't reread those two files, so the server came back without the variable. That variable is also a switch: when it is set, the server uses the Foundry API key, and when it is unset, the server gets a Microsoft Entra ID token instead. The team had prepared no Entra identity.

**A false lead.** Someone suggested that the old `ANTHROPIC_API_KEY` would cover the gap. It can't. Under `bedrock`, `vertex`, `foundry`, or `gateway`, the server needs no Claude API key and ignores `ANTHROPIC_API_KEY`, `ANTHROPIC_AUTH_TOKEN`, and `ANTHROPIC_BASE_URL`. Only a model gateway key that you tell the server to read from one of them is exempt.

**The fix.**

```bash
docker compose up -d
```

**The procedure, as now written down.**

1. Add the provider's `inference:` block to the settings file.
2. Give the server the provider's credential. On Docker Compose, each variable and file has to be passed to the server.
3. Restart the servers, or run `docker compose up -d` if step 2 changed `.env` or `docker-compose.yml`.
4. Check the provider.

**For the Kubernetes install.** The server chart passes no AWS, Google Cloud, or Azure variables, so cloud credentials come through workload identity. A Foundry API key goes in the `cma-server-upstream` Secret, which carries a different name when the server values file has `earlierNames: true`.